Your identity provider does two jobs in Claude Platform OAuth (beta): it signs short-lived JWTs for your back end, and it publishes its public keys as a JSON Web Key Set (JWKS). It runs in your own infrastructure and is never Anthropic. For Anthropic to accept JWTs signed with your keys, your organization registers the identity provider in Workload Identity Federation, a Claude Console feature.